**Lucid connector: tools for specific diagram types**

The Lucid connector, a Claude marketplace integration for generating Lucidchart diagrams from a conversation, includes several tools that are each named for one kind of diagram:

- `lucid_create_erd`
- `lucid_create_mind_map`
- `lucid_create_org_chart`
- `lucid_create_sequence_diagram`

In order, these cover ERDs (entity relationship diagrams), mind maps, org charts and sequence diagrams.